When Claude Code can't verify a session's git worktree (its separate working directory), or can't vouch for it from the launch location, a resume through `claude -p` or the Agent SDK is refused and stops. Interactive users know these cases as `Could not verify` and `Could not re-enter`. The failed verification prints `Error: could not verify worktree <path> for this resume, so the resume was aborted...` in non-interactive modes, and the launch-location case prints `Error: ...The worktree binding is kept.`